After a cleanup button runs in a veterinary clinic's mail assistant, the archived messages stay on screen until the receptionist reloads the page. The developer also wants a count of what was moved.

The archive-old-newsletters action handler in the email-agent demo of the claude-agent-sdk-demos repository covers both needs. This TypeScript function runs when a user clicks the action's chat button. It archives each found email by its `message_id`, then returns `refreshInbox: true`, the result field that says to refresh the inbox after the action, along with structured `data`:

```typescript
let archived = 0;
for (const email of emails) {
  await context.archiveEmail(email.message_id);
  archived++;
}

return {
  success: true,
  message: `Archived ${archived} newsletters older than ${daysOld} days`,
  data: {
    archivedCount: archived,
    daysOld,
    sources: ["TechCrunch", "Morning Brew", "Hacker News"]
  },
  refreshInbox: true
};
```

Here `emails` holds the search results and `daysOld` is the age threshold.